Continuing to work in Claude Code while an agent carries on separately was made possible by two releases in December 2025. Waking the main agent with a message from an asynchronously running agent or bash command came in version 2.0.64 (December 10, 2025). The earlier piece, letting agents run while the user keeps working, shipped in version 2.0.60 (December 6, 2025) under the name background agent support.